A Claude Code session can end up marked stuck when its self-hosted runner is forced out of the pool and the session has been requeued repeatedly before. Other sessions on the removed runner go back into the pool's queue. The forced removal behind either outcome is visible in the Claude Compliance API feed, `GET /v1/compliance/activities`, as `claude_code_runner_deleted`.